**Decision guide: where a number in a Claude API cost report may come from**

Each dollar amount, multiplier or published figure in a cost audit needs a current origin. Work down this list and stop at the first option that is available.

**Can you fetch Anthropic's live pages?** Use them. The Pricing page supplies per-model rates and multipliers. The Cost Optimization page supplies current measured expectations and the recommended starting model. Fetch both before writing a figure into a report or into code, note when they were fetched, and cite the page next to each figure.

**Did a fetch fail?** State that in the report, then handle the two kinds of figure separately.

- For rates, when the organization has Usage and Cost Analytics API reports, compute realized rates: amounts from `GET /v1/organizations/analytics/cost` divided by the corresponding token counts from `GET /v1/organizations/analytics/usage` for an identical range.
- For rates without those reports, ask the project's owner for current prices.
- For measured expectations, describe sizes in relative buckets and give no figures.

**Does either exception apply to the computed rate?** A seat-based Claude Enterprise plan shows usage credits only on both endpoints, so ask for rates if the division cannot yield them. A model with long context pricing, meaning its prices change with prompt length, needs its derived rate checked against the Pricing page before use.

**Is nothing available, and a number still wanted?** Only then may a remembered figure appear, marked "unverified - from memory" at every occurrence. Memory does not count as a source for any model.